**Q: My plugin zip gets rejected by Claude for Government. I made it on Windows with `Compress-Archive`. Is the problem that everything sits inside one top folder?**

The top folder is fine. A zip that wraps everything in one top folder works, as long as the plugin holds no dot-prefixed files other than the permitted ones, `.claude-plugin/` and a root `.mcp.json`. Zipping the plugin folder or downloading a repository as a ZIP produces that layout.

Check the path separators. Paths inside the zip must use forward slashes, and `Compress-Archive` in Windows PowerShell 5.1 can write backslash paths, which the upload rejects. Rebuild the zip with File Explorer's **Compress to ZIP file**, which writes forward slashes, and upload it again on the **Plugins** card.